**Replay protection for federation issuer tokens**

Replay protection in the jwt-bearer exchange works by enforcing JTI single-use, and it reaches only assertions that include a `jti` claim. A token that lacks the claim is still accepted, with no single-use enforcement applied to it. Whether this enforcement is on for a given issuer's tokens can be read in the Anthropic Terraform provider from the Boolean `check_jti`, an attribute of items in the `anthropic_federation_issuers` data source.